**Q: What does this mean? I wasn't even generating anything, only counting tokens for Claude Mythos 5.1.**

```
tool_choice: type "tool" and "any" are not supported for this model.
```

That message accompanies a 400 from the Claude API. Your request sets `tool_choice` to `{"type": "any"}` or `{"type": "tool", "name": "..."}`, which force a tool call, and Claude Mythos 5.1 rejects forced tool use.

The rejection is not limited to ordinary message requests. It also applies on `count_tokens` and on Batches, which explains why a token count failed. Claude Mythos 5.2, Claude Fable 5.1 and 5.2, Claude Opus 5.5 and 5.6, and Claude Sonnet 5.5 and 5.6 behave the same way. Switch to `{"type": "auto"}` or `{"type": "none"}`, which these models accept.